`anthropic-version` and `anthropic-beta` must both accompany every request to Claude Platform's Usage and Cost Analytics API, which is in beta. The beta header has this value:

```text
anthropic-beta: analytics-usage-cost-2026-08-24
```

A direct HTTP request also carries a credential. A key goes in the `x-api-key` header, while an access token goes in an `authorization: Bearer` header that replaces `x-api-key`. Callers who use the Anthropic SDK or the `ant` CLI have `anthropic-beta` and `anthropic-version` sent for them.